Claude Sonnet 5.6, described as the best combination of speed and intelligence, accepts `low`, `medium`, `high`, `xhigh` and `max` for the effort parameter, which sets token spending on Claude Platform. Each end of that range has a drawback. At `low` the model uses fewer tokens but checks its work less. At `max` it can use many more tokens for no gain, so when `medium` isn't enough, try `high` and `xhigh` first.